A travel agency's lone engineer is designing an itinerary service with three jobs: searching the web for venues, reading the agency's partner-hotel files, and totalling costs. He assumes every part of the team has to share one model and one prompt.

That restriction does not exist in Claude Managed Agents (beta). A coordinator agent runs the specialists listed in its `multiagent` roster, and each specialist is a full agent with its own model, system prompt and toolset. Model tiers can therefore be mixed per role. He creates each one separately with the Anthropic Python SDK:

```python
venue_researcher = client.beta.agents.create(
    name="venue_researcher",
    description="Finds venues for a trip.",
    model="claude-opus-5",
    system="Use web search to find venues.",
    tools=[{"type": "agent_toolset_20260401",
            "configs": [{"name": "web_search"}, {"name": "web_fetch"}]}],
    betas=["managed-agents-2026-04-01"],
).id
```

The cost agent gets its own `create` call, where he can pass a different `model`, `system` and `tools`. Both IDs then go in the roster's `"agents"` list.